**Sizing a Claude API request before committing to it**

Knowing how large an input is lets an application decide whether to truncate it, summarize it, or hand it to the Files API, which matters most when users can supply input of any length. On the Claude API that measurement comes from the token-counting endpoint, called first as a gate. One case needs another method: a request with server tools is rejected by that endpoint. There, the developer sends the request with `max_tokens: 1` and reads the billed input from the result, accepting that this is a small paid model call.